**How do I cut off an agent's identity tokens in self-hosted Claude Managed Agents, and is it instant?**

Either remove the MCP server entry from the agent or archive the agent. Both stop that agent's tokens, the short-lived JWTs your server signs for each tool listing and tool call.

Tokens that have already gone out aren't invalidated by this. Each remains valid until the time in its `exp` claim, which by default is at most 5 minutes. Suppose you archive an agent just after it called a tool on your MCP gateway: the token from that call can still pass the gateway's checks for the rest of its lifetime, and whoever holds it can act as the agent at that audience until then.